**Filling in a vendor inventory: what release stage and agreement do I list for EFS?**

*A teammate said it's GA with its own standalone contract. We use it with our own bucket.*

List it as beta. Enterprise Frontier Safeguards (EFS) is a beta feature, and workspaces can use it with customer-owned storage, meaning your organization's own Amazon S3 or Google Cloud Storage bucket.

For the agreement column, EFS is available under your organization's agreement with Anthropic. Examples of such terms are the Internal use only terms, the Commercial Terms of Service (https://www.anthropic.com/legal/commercial-terms), and the Service Specific Terms (https://www.anthropic.com/legal/service-specific-terms). Check which of these make up your own agreement, and record those in the inventory along with the beta label.